Someone tidying up keys in AWS KMS, Google Cloud KMS, or Azure Key Vault needs to know whether Anthropic uses one of them to encrypt stored Claude data. If such a key gets deleted, the data under it is beyond Anthropic's recovery. If it gets disabled, Anthropic's ability to decrypt that data ends within about an hour. Both outcomes apply to a key attached under customer-managed encryption keys (CMEK).